**Q: Can I silence Anthropic's marketing emails for just our support team on Claude Enterprise and leave everyone else subscribed?**

Not with the organization setting. "Email updates from Anthropic," which controls emails about new features, tips, and occasional offers, applies to the whole Enterprise organization and can't be turned off for only some members.

For a partial result, leave the setting on and let individuals opt out. Any member can unsubscribe at any time using the link in any marketing email. The reverse approach doesn't work: if you turn the setting off, the members who still want these emails cannot restart them on their own while it stays off.